**Q: We get prompt events from Cowork but nothing for Claude's replies on some older laptops. Is there an event for replies, and what's in it?**

There is: `assistant_response`. Cowork logs this OpenTelemetry event when the model finishes a response that includes text output, and it needs Claude desktop app version 1.17377 or later, so check the version on those laptops. Beyond the standard attributes, it carries `event.timestamp`, `event.sequence`, `model` (the model that produced the response), `request_id` (the API request identifier), `response_length` and `response` (the text). A `tool_use_id` attribute is added when Claude sent the text by calling a message tool. Whether `response` holds real text depends on your content capture settings. Monitoring itself is offered on Team and Enterprise plans.